Seventy days remain on the signing authority that a wind-farm operator supplied when it connected Claude to its turbine maintenance logs. The admin page shows no warning, so the developer pencils in the replacement for next month.

The deadline has already gone by. With the **Your own CA** certificate option for an MCP tunnel in Claude Enterprise, the certificate authority (CA) must be replaced more than 90 days before it expires. The tunnel's page in claude.ai lists the CA's expiry date, but it warns only 30 days before the last valid CA expires, which is too late for this option. The reminder belongs more than 90 days ahead of the listed date, and the new CA is deployed before an Owner revokes the old one.

The server certificate is tracked separately. Its expiry date is in the install, where the developer checks that renewal runs.